**Questions and answers: why Brian Impact Foundation chose Claude**

*What kind of organization is it?*
Brian Impact Foundation is a nonprofit that concentrates on solving social problems with technology. It gives grants to nonprofit organizations and offers fellowships to individual innovators. In Anthropic's customer case study it appears as a small Asia Pacific customer of the Claude Platform.

*Why use a large language model (LLM) for philanthropy at all?*
Project director Soomin Syd Kim pointed to the nature of the material. Most data used in the philanthropy sector is unstructured, she said, which makes it "perfect for GenAI and large language models." She compared it to a similar problem that investors face when they perform due diligence.

*What drew the foundation to Anthropic in particular?*
When Kim was selecting an LLM, two things attracted her: Anthropic's focus on safety and Claude's capabilities. She singled out Claude's long context window, that is, its capacity to handle a large amount of text at once. It was significant, she said, because the foundation processes a lot of news articles.

*What does the foundation say it gained?*
Kim summed it up this way: "Partnering with Anthropic has helped our team of 13 discover a larger number of fellowship applications and review every application more thoroughly. This enables us to increase equity in our fellowship application process, strengthening our mission to support innovators using technology to make the world a better place."